Hybrid mode is the server path of Tier 1, Local Docker, the local hosting setup for the research agent in Anthropic's claude-cookbooks repository. It is launched with Docker Compose from `claude_agent_sdk/hosting/docker/`:

```bash
cd claude_agent_sdk/hosting/docker/
docker compose up --build
```

The command starts the FastAPI server and mounts `./sessions` at `/data` inside the container, so conversations with the agent survive container restarts.